Cloning a Git repository into a fresh folder such as `vendor/lib`, or creating one in `lib`, is something Claude Code can permit for sandboxed commands on macOS, at the price of a weaker sandbox. The permission reaches at most two levels below the working directory, and it never covers dot-prefixed paths like `.build/lib`. From v2.1.346 onward, you grant it by changing the Boolean `sandbox.allowNewRepositories` from its default of `false` to `true` in user settings (`~/.claude/settings.json`) or managed settings.